**Questions about `sources` in the Claude Tag Slack workspaces data source**

These answers concern `anthropic_beta_claude_tag_slack_workspaces`, a data source in the public beta Anthropic Terraform provider. Its `items.sources` object reports the settings level from which each of a workspace's settings comes.

*Is `items.sources.guest_policy` a list?*
No. It is a nested object that names the settings level the workspace's guest policy comes from. The guest policy is what Claude does in a channel while a Slack guest is present.

*Is `items.sources.instructions` a list?*
Yes. Several levels can contribute text to `instructions`, and the list has every one that does.

*Do the two use different level names?*
They share one set. Both the `guest_policy` object and each element of the `instructions` list have six nested attributes, all read-only: `slack_workspace`, `slack_parent_channel`, `slack_grid_channel`, `slack_default`, `slack_channel` and `default`.

*What does `slack_grid_channel` contain?*
A single read-only nested attribute called `slack`, which holds Slack's own identifiers for the channel under another workspace. That is true under `environment_id`, `guest_policy` and `instructions` alike.

*Which fields are inside that `slack` object?*
Two read-only strings. `workspace_id` is Slack's identifier for the workspace the channel is in; it begins with `T`, as in `T0123ABCD`. `channel_id` is Slack's identifier for the channel itself; it begins with `C` or `G`, as in `C0456EFGH`.

*What is the full path to a Grid channel's Slack identifier for the guest policy?*
It is `items.sources.guest_policy.slack_grid_channel.slack.channel_id`. Replacing `guest_policy` with `environment_id` gives the matching path for the environment setting.